**Advisor model output under zero data retention**

Advisor model output, meaning the plan or course correction that a higher-intelligence advisor model gives a faster executor model, is returned in the API response when the beta advisor tool is used on `/v1/messages`. It arrives in an `advisor_tool_result` block. After the response, nothing is stored server-side. This handling describes the tool's eligibility for zero data retention (ZDR). Restrictions still apply to Covered Models such as Claude Opus 5.6, which require 30-day data retention unless the organization qualifies to use them with ZDR.